Narrated corrections, where the model tells the user it is revising an earlier statement, occur more on Claude Opus 5 than on prior models and can be undesirable in user-facing products. This prompt limits them to the ones that matter:

```text
Only correct an earlier statement when the error would change the user's code, conclusions, or decisions. State corrections plainly and briefly, then continue the task. For slips that change nothing for the user, make the fix and move on without noting it.
```